**`mcp_server` and `mcpServer` (TypeScript Agent SDK)**

`mcp_server` and `mcpServer` are the two field names under which the TypeScript Agent SDK delivers `McpServerProvenance`, the object naming the MCP server behind an `mcp__*` tool and the origin of its definition. The snake_case `mcp_server` appears on five hook inputs: `PreToolUse`, `PostToolUse`, `PostToolUseFailure`, `PermissionRequest` and `PermissionDenied`. The camelCase `mcpServer` appears on the `CanUseTool` options. Neither field is present when the tool doesn't come from an MCP server. Both require Agent SDK v0.3.274 or later.